Shipping to production became the constraint once agents could construct large parts of a system, according to Datadog's Sesh Nalla, who saw this while working on the Helix streaming service. People still had to coordinate each release using tools designed for people. To get past that, Datadog needed a way for agents to build their own tools inside a runtime that was both verified and policy-driven, and the runtime it arrived at was Temper.